**Users paste huge documents into our app. Can we catch oversized prompts before they go to Claude?**

Yes, run them through the Claude API's token counting endpoint, `messages/count_tokens`, first. It takes the same structured inputs as message creation and returns the total as `input_tokens`. Compare that number with the context window of the model you're targeting to confirm that the prompt fits. The same check helps you stay within your usage tier, since you know a request's size before sending it. Two cautions apply. The count is an estimate, and the actual input tokens can differ by a small amount. It also follows the tokenizer of the `model` you pass, so use the ID that will handle the request. Counting is free and has its own rate limit, independent of message creation.